How much will the scripts cost? A woodworking app has Claude compute cut lists that waste as little plywood as possible, and its developer needs a monthly estimate. The app never reads the web.

The Claude API's code execution tool, where Claude runs commands in a sandboxed container, is billed by execution time whenever the request lacks `web_search_20260209`, `web_fetch_20260209` or a later version of either. Three numbers define the charge:

- Execution time has a 5-minute minimum.
- Every organization receives 1,550 free hours per month.
- Hours past 1,550 cost $0.05 USD per hour, per container.

If the cut-list feature used 2,000 hours in a month, 450 hours would be billable, which comes to $22.50 USD. The estimate should apply the 5-minute minimum instead of the seconds that a quick script takes, and token costs are counted separately.